**Q: I've run Google Ads for years and like to sit down once a week to decide what to improve next. Does HireOtto's Claude plugin have anything built for that routine?**

HireOtto Marketing Skills includes `google-ads-weekly-optimization`, which fits that habit. The skill reviews mature Google Ads performance. Alongside performance, it goes through search terms, opportunities in keywords and in ads, and Search visibility. It also reviews prioritized optimization candidates, which speaks to your question of what to improve next. Checks on delivery interruptions and spend changes over a day or a short period fall to a different skill in the same plugin, `google-ads-daily-ops`.